**Q: We incorporated recently and want Enterprise Frontier Safeguards on Claude Platform on AWS by next week. Realistic?**

Don't plan on it. Review of an Enterprise Frontier Safeguards (EFS) application can take several weeks. Eligibility is also worth a look before you spend the effort, because the program is meant for established organizations that Anthropic is able to verify from public records.

If your company fits that description, submit the application in the Verification Portal, which is Anthropic's site for applying to programs. The portal is where companies get approved for EFS, which is in beta, on Claude Platform on AWS, on Claude Platform, and on Claude Models on Google Cloud (Anthropic managed).